The session tool runner, found in Anthropic's Python, TypeScript and Go SDKs, has one part of the work in a Managed Agents session: it runs the developer's tools for the session's custom tool calls. It does not run the agent loop, because the session itself does that. This differs from the tool runner used with the Messages API, where the SDK helper handles the agentic loop. Managed Agents support is in beta for all models on the Claude API and Claude Platform on AWS.